# The dsar-response skill in the Privacy Counsel Plugin

A Data Subject Access Request (DSAR) comes with a deadline set by the applicable legal regime and a process that can go wrong in several places. The `dsar-response` skill, part of the Privacy Counsel Plugin (`privacy-legal`) in Anthropic's GitHub repository anthropics/claude-for-legal, walks through such a request and drafts the reply. It also handles deletion, portability and correction requests. The work covers verifying identity, locating data system by system, assessing exemptions, and drafting both the acknowledgment letter and the substantive response letter.

A user starts it with a command and either pastes the request or describes it:

```
/privacy-legal:dsar-response
[paste the request email]
```

The skill is also meant for moments when someone pastes an access, deletion, portability or correction request, or says "DSAR came in", "access request", "right to be forgotten" or "someone wants their data".

Its house rules come from `~/.claude/plugins/config/claude-for-legal/privacy-legal/CLAUDE.md`, under the heading `## DSAR process`. That part of the file records the systems list (every place user data lives), the identity verification method, the response SLA, and who handles routine requests versus who receives escalations. An empty or stale systems list is something the skill tells Claude to flag, since a complete DSAR is impossible without knowing where to look.

The order of work is fixed. Claude is instructed to classify the request type first and check the escalation triggers; if any fire, the request is routed before anything else proceeds. Identity verification, the walk through the systems list, exemption analysis and drafting follow. The result is a draft only. The skill tells Claude not to send it, because a human reviews and sends, and to log the DSAR according to the house process.